A fitness-tracking app has a coaching feature that imports the OpenAI SDK and a data-science notebook that predicts churn. Its developer, curious about Claude, wonders why Claude's specialised API guidance never turns up while he works on those files.

That is expected. The `claude-api` skill, an open-source Agent Skill with reference material for the Messages API and Claude Managed Agents (beta), does not activate for general programming tasks, for ML or data-science work, or for code that imports other AI SDKs such as OpenAI.

When he does have a Claude API question, he can invoke the skill manually by typing `/claude-api` in any environment where it is installed, including Claude Code, which bundles it. The command works alone, with a subcommand such as `migrate`, or with prose:

```text
/claude-api help me build a streaming coaching chat with the Messages API
```